**Q: I have Shopify and my accounting software, but nothing else hooked up. Will the business pulse in Anthropic's Small Business plugin even run?**

Yes. The business-pulse skill belongs to Anthropic's Small Business plugin, which lives in the anthropics/knowledge-work-plugins repository on GitHub, and it builds its report from whatever happens to be connected. Its "More sources" reference file adds two further data sources, Shopify and the accounting ledger, and describes them as "two more legs into the same pulse." Adding them doesn't make them requirements. The skill's stated behavior is that the pulse "still builds from whatever is connected and degrades gracefully," so a missing connector does not stop the pulse from being produced.